**Claude Tag Activity page: location and tabs**

The Activity page is the audit view for Claude Tag in admin settings, and it opens for Owners of the Claude organization. Its address is `claude.ai/admin-settings/claude-tag/audit`. You can also reach it by selecting **Claude Tag** in the admin settings sidebar and then **Activity** under it. The page has three tabs: **Scheduled work**, **Memory** and **Network events**.